**Changing the tool set between phases of an agent**

An agent on the Claude Messages API moves from a build phase to a review phase and sends a smaller set of tools. The next request returns a 400 error, although the build finished long ago. Check whether a removed tool was ever answered with a running result in this conversation. Async tools require such a tool to stay defined in all subsequent requests, whether its call is active or over. Restore that tool's definition in `tools`.